Two outcomes show that the **Continue with Claude** option (beta) works on a connector's test page. A first-time user sees pages that match those on your test server; you check this by clicking **Connect**, accepting the option in Claude's dialog box and completing the connection. A returning user arrives at the account created earlier; you check this by logging out of your product and repeating the flow. On the test page for sign-up from your connector, that repeat starts with **Test again**.